"Trim the intro, add captions, then export," a creator tells a video editing assistant built on the Claude API. The interface streams each action as it arrives. This time the trim appears, the captions step spins forever, and the export never shows up.

The assistant uses strict tool use (`strict: true`), the part of structured outputs that holds a tool's input to its schema. When a response stops early, a strict tool call that doesn't match its schema is left out, and so are the calls after it. That accounts for both the captions and the export. On a stream, the block for the mismatched call can stay open, which explains the spinner.

The editor should not wait for that block to close. It should read the stop reason and run tools only when it is `tool_use`, leaving even the trim unexecuted otherwise.